**Why a Slack chat with Claude is missing from claude.ai**

Looking through claude.ai chat history for an exchange that started in Slack turns up nothing, and that is the expected behavior. Each platform holds its own record of conversations. A 30-day window also matters: within that period after a user disconnects, the conversations they had with Claude in Slack get deleted. These two rules describe how history is handled for Claude in Slack.